**Subdomain coverage when two allow lists meet**

A session's agent permits `example.com` for `web_fetch`, and a listed subagent permits only `docs.example.com`. Because a listed domain covers its subdomains, both lists cover `docs.example.com`, and the subagent can fetch it. Only the session agent's list covers `api.example.com`, so that host is out of the subagent's reach. Multiagent sessions in the Claude Managed Agents beta require all applicable allow lists to cover a host, which limits a listed agent with its own `allowed_domains` to the overlap with the session agent's `allowed_domains`.